Deleting a chat conversation on Claude.ai can succeed or fail, and the Compliance API feed (`GET /v1/compliance/activities`) uses a different activity type for each outcome. A deletion request that failed shows up as `claude_chat_deletion_failed`, a `ClaudeChatDeletionFailed` object. A conversation that was actually removed is identified by `claude_chat_id`, with its project, if it had one, in the optional `claude_project_id`. That completed deletion is a `ClaudeChatDeleted` object of type `claude_chat_deleted`.